Nadia runs a nightly job that has Claude Code summarize open pull requests with `-p`. She plans a wrapper that spots truncated text and asks for the rest.

Claude Code already covers part of that. In a non-interactive session, which includes `-p` runs, Agent SDK runs and cloud sessions, a cut-off response in the main conversation that contains text but no tool calls doesn't end the turn. The turn continues from the partial output. For such a response, `The response above may be incomplete.` appears only once Claude Code has used up those continuations. Before v2.1.246, a non-interactive turn ended with the notice on the first cut-off.

If the notice does appear, `--output-format json` or `stream-json` reports it in the `result` field. Once the connection is stable, Nadia resumes the session and sends `continue`.